# Three tokens, three clocks

An app that offers signing in with Claude (a Beta Service whose endpoints, parameters and behavior can change) can hold up to three tokens after a token request. They differ in purpose, in lifetime and in the condition for receiving them.

| Token | Returned when | Lifetime | Role in sign-in |
| --- | --- | --- | --- |
| `id_token` | `scope` includes `openid` | 10 minutes after issue | Identifies the person; no other field does |
| `access_token` | Part of the token response | 1 hour (`expires_in` is `3600`) | None, since the ID token carries the person's details |
| `refresh_token` | The sign-in included `offline_access` | Seconds given in `refresh_token_expires_in` | Obtains a current ID token |

Alongside them, the response reports `token_type` as `Bearer` and lists the granted scopes in `scope`. With no refresh token, `refresh_token_expires_in` is left out.

The ID token is a signed JWT, and the app validates it before using any claim. Its clock is read from the claims: `iat` is the issue time, `exp` the expiry time, and `nbf` the moment before which the token isn't valid. Three more claims describe the token itself. `iss` is `https://identity.anthropic.com/users`, `aud` is the app's client ID, and `jti` is a unique ID.

When the app needs a current ID token, for instance to confirm that the person's access hasn't ended, it sends a token request with `grant_type` set to `refresh_token` plus its `refresh_token`. The ID token that comes back has fewer claims than the one from sign-in. Sign-in has its own refresh rules. They replace those in OAuth endpoints and parameters and in Refresh the OAuth tokens, which apply to billing connections only.